How many rounds should a food truck's shift-roster assistant allow? Its developer guessed three and wrote `for _ in range(3)`. Short requests finish early and break the code, while longer ones get cut off with shifts unassigned.

No guess is needed with tool use on the Claude Messages API. An agentic loop might run once or several times, depending on how Claude (here `claude-opus-5-6`) breaks the task down. Every response has a `stop_reason`, and the value `"tool_use"` means Claude is waiting for a tool result. Testing that field replaces the counter in Python:

```python
while response.stop_reason == "tool_use":
    # run the requested tool and append both turns to messages
    response = client.messages.create(
        model="claude-opus-5-6", max_tokens=1024, tools=tools, messages=messages
    )
```

The same code then serves a one-shift change and a full week's roster, without knowing the number of tool calls beforehand.